Counting distinct IDs can overstate how many projects a report covers. In the beta project and project tag reports of the Usage and Cost Analytics API on Claude Platform (header `analytics-usage-cost-2026-08-24`), a row whose ID starts with `chan_` and a row whose ID starts with `claude_proj_` may belong to the same project. Both prefixes can show up for a project once it has been upgraded, and the result is normal for these reports.